**If my worker dies halfway through an Activity Feed catch-up and restarts from the old cursor, what should I expect?**

Expect to receive some activities a second time. The Activity Feed in Anthropic's Compliance API is at-least-once, so a retry after a partial failure can re-deliver records you already stored. A catch-up loop persists its cursor only after `has_more` is `false`, which means a crashed run restarts from the earlier cursor and fetches again the pages it had already saved. Make your storage step safe to repeat by deduplicating on each activity's `id` field: when an incoming `id` is already in your store, skip that record instead of writing another copy.